**Q: Do I still need the `ce-plugins-2026-09-01` header for plugins in the Anthropic PHP SDK? Also, my call to the beta `set` method for an installation setting broke after upgrading.**

You don't need the header. Version 1.21.0 (2026-12-14) added support for plugins and plugin marketplaces outside beta, and the beta plugins methods stopped sending the `ce-plugins-2026-09-01` beta header because the API no longer needs it.

The broken call comes from a rename in the same release. The beta method that writes a plugin's installation setting changed from `set` to `update`, which is the name it has outside beta. Replace `set` with `update` at those call sites.